Hannah builds next year's software budget for a design agency. Her spreadsheet has a Claude line that multiplies headcount by a per-person figure. IT has told her the agency is moving from Claude Enterprise to running Claude through its own cloud subscription, and she wonders how many licenses to enter.

The answer is none. With Claude Desktop on 3P, meaning Claude Desktop configured to send inference through a third-party provider, there are no seat licenses. The cloud provider bills the organization, and the organization pays for the tokens it uses.

Hannah's headcount formula no longer describes the cost. She replaces it with a usage-based line tied to the cloud provider's bill, and she asks the admin of the cloud subscription that will run inference to send her the actual charges once the pilot group starts working.